**Confirming before Claude Code contacts organization admins**

A request that reaches an organization's admins involves other people, so a chance to confirm it before it leaves is useful. Claude Code added that check on July 15, 2026, in release 2.1.211. The command affected was `/usage-credits`, which was changed to prompt for confirmation ahead of sending anything to those admins.